**Constraints on MCP prompts**

Prompts in the Model Context Protocol (MCP), the message templates that users pick as slash commands or menu items, come with three constraints listed in the `build-mcp-server` skill of Anthropic's `mcp-server-dev` plugin. Arguments are string-only, with no numbers, booleans or objects, so any conversion happens inside the handler. The result is a `messages[]` array, which can include embedded resources or images as well as text. The handler has no side effects: it builds a message and does nothing else.